Yuki wants to add one rule of her own to auto mode in Claude Code for a research codebase. She hesitates, because writing her own list would replace the rules that ship with the product, and she wants to keep those.

Claude Code 2.1.118 introduced a marker for this. Including the string `"$defaults"` in a list adds custom rules alongside the built-in list instead of replacing it. The marker works in three places: `autoMode.allow`, `autoMode.soft_deny` and `autoMode.environment`.

Yuki's rule belongs in `autoMode.soft_deny`, so she writes it there and includes this entry in the same list:

```
"$defaults"
```

The built-in rules then apply together with hers. If she leaves `"$defaults"` out, her custom list replaces the built-in one. The string begins with a dollar sign.